Rebecca Fraser, a solutions architect, is choosing how to add Zoom Cobrowse to a bank's web app. She could use a ready-made agent screen or build her own, and the client has asked to control the session PINs.

Two distribution patterns appear in the Cobrowse runbook of the partner-built Zoom plugin (anthropics/knowledge-work-plugins):

- **CDN path:** the customer SDK together with an agent desk that Zoom hosts, shown in an iframe.
- **npm path:** a custom integration, where BYOP mode is required for custom PIN control.

Because her client wants control over PINs, Rebecca is looking at the npm path with BYOP mode. The runbook adds a warning she should pass to the developers: using the npm agent integration without BYOP expectations leads to flow mismatches.